**Do I have to add up tokens from every model call myself to get totals for a Managed Agents session?**

That work is done already. In Claude Managed Agents (beta), the session object carries cumulative figures in `usage`. Fetch the session once it has gone idle to get the latest totals:

```json
{
  "id": "sesn_01...",
  "status": "idle",
  "usage": {
    "input_tokens": 5000,
    "output_tokens": 3200,
    "cache_read_input_tokens": 20000,
    "cache_creation": {
      "ephemeral_5m_input_tokens": 2000,
      "ephemeral_1h_input_tokens": 0
    },
    "list_cost": { "amount": "187", "currency": "USD" },
    "active_seconds": 342.5,
    "server_tool_use": {
      "web_search_requests": 3,
      "web_fetch_requests": 0
    }
  }
}
```

Four fields cover tokens: `input_tokens`, `output_tokens`, `cache_read_input_tokens` and `cache_creation`. The others are `list_cost` for cost at list rates, `active_seconds` for active time, and `server_tool_use` for server-executed tool requests.